# Troubleshooting: MCP Events webhook deliveries never reach the handler

These entries apply to webhook delivery in the Events extension for the Model Context Protocol, as accepted in SEP-3415 (created 2026-10-05, status Final).

**The API gateway refuses deliveries for lacking a bearer token.** The HMAC in `webhook-signature` is checked by application code once a request has been routed, so it is of no use to infrastructure that authenticates first. Cloud endpoints needing a platform-issued identity token and mTLS-only meshes fail the same way. No setting fixes this on the server: the extension cannot pass bearer tokens through, perform an OAuth client-credentials grant, or attach OIDC identity tokens for the tenant, although a future revision may consider these if deployment experience warrants it. Register the URL of a tenant-controlled forward proxy that is publicly reachable, terminates HMAC, and re-authenticates to downstream services as the internal network requires.

**A firewall rule drops legitimate requests.** Compare the rule with the invariants. Deliveries are `POST` only, have `Content-Type: application/json`, and always include `webhook-id`, `webhook-timestamp`, `webhook-signature` and `X-MCP-Subscription-Id`. Dropping requests without one of these headers is a permitted pre-filter, while HMAC stays the security boundary.

**A rule keyed on User-Agent blocks traffic.** Remove it. The extension specifies no User-Agent, and such matching SHOULD NOT serve as a security control in any case. A standard MCP format was under discussion in SEP-1336; webhook deliveries would adopt it only if it is accepted.

**One large event was rejected and never retried.** Check for a `413 Payload Too Large` response. Servers MUST regard `413` as a non-retryable failure for that event. Receivers and intermediaries MAY send it for bodies above 256 KiB, the size that servers SHOULD stay at or under.